Two gardeners write to a community-allotment waiting-list site in the same week. One deleted her Claude account and can't get in. The other registered through his employer's Claude account, and the button no longer works for him. Neither has any other login on the site.

Both cases are expected with Sign in with Claude, which is in beta. After a user deletes their Claude account, they can no longer sign in with Claude, and Anthropic sends the app no notification. What happens to the first gardener's account on the site, along with her place in the queue, is the developer's decision.

The second case can arise because some people in Claude Enterprise organizations can't sign in with Claude, even if they signed up that way earlier.

The developer should give every account another way to log in.